**The `scripts/` folder of a skill**

`scripts/` is the optional skill folder for executable code such as Python or Bash. The skill-creator skill in Anthropic's financial-services repository says to include it when the same code is being rewritten repeatedly or when deterministic reliability is needed, and gives `scripts/rotate_pdf.py` for PDF rotation tasks as its example. Scripts are token efficient and deterministic, and they may be executed without being loaded into context. The guide notes that Claude may still need to read them for patching or environment-specific adjustments.